Notes attached to Claude roles in a shipyard's equipment-and-software tracker are filed under the role's name, typed in by hand from the claude.ai screen. For one role, the tracker's lookup finds no match in the API response.

The Claude Enterprise Admin API reports a custom role's name in `display_name`. When Anthropic provisioned the role, that value can differ from the label that claude.ai shows, and Anthropic might change it. A name is therefore a poor key. The lasting reference is the role's `id`, such as `rbac_role_01CdEfGhIjKlMnOpQrStUv`.

File the notes under the `id` and fetch the name when it is time to show it, here with the Python SDK and a `read:members` key:

```python
client = anthropic.Anthropic()

role = client.beta.organization.rbac_roles.retrieve("rbac_role_01CdEfGhIjKlMnOpQrStUv")
print(role.id, role.display_name)
```